The `iterations` array of `history.json`, the file where Anthropic's skill-creator plugin tracks version progression in Improve mode, describes versions of a skill. An entry records `version` (an identifier such as v0, v1, ...), `parent` (the version it was derived from), `expectation_pass_rate` (the pass rate from grading), `grading_result` and `is_current_best` (whether it is the current best version). In the schema's example, the baseline v0 has a `null` parent:

```json
{
  "version": "v0",
  "parent": null,
  "expectation_pass_rate": 0.65,
  "grading_result": "baseline",
  "is_current_best": false
}
```